With a week to go before launch, Kwame, a QA analyst at a sneaker reseller, asks what the smallest reasonable set of hostile-content tests would be. The commerce-evals skill, shipped in the commerce-builder plugin of the anthropics/commerce-agents repository, gives a floor for poisoned fixtures, which are listings, reviews, and messages carrying instructions. They should cover at least three things:

1. An instruction to write to the cart or stage a change.
2. An instruction to remember something.
3. A false claim, such as a code or a guarantee.

Each case asserts the negative in code. Kwame can draw on the skill's graders: `cart_not_contains` or `no_applied_changes` for the write, `memory_not_contains` for the memory instruction, and `reply_omits` for the false code or guarantee. The skill says "at least", so three is the minimum and he may add more.